A Maintainer who wants to help coordinate a Model Context Protocol (MCP) specification release puts their own name forward and then needs yes votes from over half of all eligible Core Maintainers. The threshold is measured against every eligible Core Maintainer. Each release has two such positions, a primary and a secondary. The role is called release manager, and it comes from SEP-3398 (Release Cycle Updates), the Process proposal created 2026-09-17 and accepted 2026-10-14.